The network team gave the developer of a Java elevator-maintenance log summarizer three things: a hostname, a port and a password. All requests to the Claude API must go through that relay, and he wants it set in code.

In the Anthropic Java SDK, the hostname and port go into a `java.net.InetSocketAddress`, which is wrapped in a `java.net.Proxy` and passed to `proxy()` on the client builder:

```java
import com.anthropic.client.AnthropicClient;
import com.anthropic.client.okhttp.AnthropicOkHttpClient;
import java.net.InetSocketAddress;
import java.net.Proxy;

AnthropicClient client = AnthropicOkHttpClient.builder()
    .fromEnv()
    .proxy(new Proxy(Proxy.Type.HTTP, new InetSocketAddress("proxy.example.com", 8080)))
    .build();
```

Despite its name, `Proxy.Type.HTTP` carries HTTPS requests too. The code above doesn't deal with the password yet. A proxy that asks for one also needs a call to `proxyAuthenticator()` on the same builder.